Priya, a backend developer, spent the morning discussing a database migration with Claude in the chat panel of the Claude Code VS Code extension. After lunch she wants to keep going from a terminal, and her first idea is to copy the whole exchange and paste it into a new session.

No copying is needed. The VS Code extension and the Claude Code CLI, the command-line version of Claude Code, share conversation history. Priya opens a terminal in the folder where she started the conversation and runs:

```bash
claude --resume
```

She then selects the migration conversation and carries on from where she stopped. The folder matters: the command has to run in the one where the conversation began. The `claude` command comes from the standalone CLI, because the extension's own copy of Claude Code serves the chat panel and doesn't add `claude` to the terminal.